**Three hosts run our Claude Enterprise MCP tunnel under Docker Compose. Does it matter which one I SSH into to print the CA fingerprint?**

Yes. If you added hosts, use the first host, and run this in its deployment directory:

```bash
sudo cat data/ca.crt | openssl x509 -noout -fingerprint -sha256 | cut -d= -f2 | tr -d : | tr A-F a-f
```

It applies on release 3.0.0 or later when the install doesn't use your own server certificate. The output is 64 hexadecimal characters that show which certificate authority (CA) under **Certificates** on the tunnel's page belongs to the install. Print it before asking an Owner to revoke a CA, because requests fail immediately on installs still using a revoked one. On earlier releases, ask your Anthropic account team and revoke no certificate until then.